**Briefing: the Shadcn UI plugin in the Claude marketplace**

Shadcn UI is a plugin listed in the Claude marketplace on claude.com, at the address claude.com/marketplace/plugins/shadcn-ui. In technical terms it is an MCP server, where MCP stands for Model Context Protocol, and the subject it serves is shadcn/ui components. Two similar names are in play here: "Shadcn UI" is the title of the marketplace plugin, while "shadcn/ui" refers to the components that the plugin covers.

**What it provides.** According to its listing, the server gives AI assistants access to four kinds of material: component source code, demos, blocks, and metadata. The listing's full description reads: "A Model Context Protocol (MCP) server for shadcn/ui components, providing AI assistants with access to component source code, demos, blocks, and metadata."

**Who makes it.** The marketplace credits the plugin to Janardhan Pollle, whose name appears in the "Made by" field.

**Developer tier.** Shadcn UI is marked Verified. The marketplace explains that tier this way: "Verified plugins come from developers whose identity Anthropic has verified." For this plugin, the developer in question is Janardhan Pollle, and the party that verified the identity is Anthropic.

**How to add it.** The listing carries an "Add to Claude" link, which opens in a new tab.